Marketers who work in Braze and want Claude to answer questions, analyze trends, or provide insights have a marketplace connector meant for that purpose. It gives Claude access to Braze tools in areas such as campaigns, canvases, events, and KPIs, with only limited write support. The connector is simply called Braze, and its Claude marketplace page is claude.com/marketplace/plugins/braze.